`platformOverrides`, which holds per-operating-system settings in a `managedMcpServers` entry, is ignored by older versions of Claude Desktop on 3P; they use the entry's own values. Those versions, and some later ones, also drop a local (`stdio`) entry that has no `command` of its own. Until all devices are updated, administrators should put the Windows values in the entry itself.

```json
{
  "name": "tickets",
  "transport": "stdio",
  "command": "C:\\Tools\\tickets-mcp.exe",
  "platformOverrides": {
    "darwin": { "command": "/usr/local/bin/tickets-mcp" }
  }
}
```